**Q: Self-hosted Agent Proxy for Claude Code is up. What does ongoing maintenance involve?**

Once the proxy is running, updates and troubleshooting span six subjects: new versions, the Agent Proxy key, the serving certificate authority (CA), rollbacks, health checks, and error messages. The proxy is in public beta.

Two of those items date from setup. The Agent Proxy key is issued at **Organization settings > Cloud environments** by someone with permission to manage the whole organization, and it should exist only where the proxy reads it. As for CAs, your runners trust the ones you created for the proxy, and only the proxy uses them.

When you plan work on the proxy, remember that an outage can interrupt running sessions.